**Stopping Claude Code engines after an hour without Claude Desktop**

To end engines on a Linux SSH host after 60 minutes with no Claude Desktop connection (version 6.6395.0 or later on every device), warn users that running turns can be lost, then run this as root:

```bash
install -d -m 0755 -o root -g root /etc/claude-desktop-ssh &&
rm -f /etc/claude-desktop-ssh/settings.json.new &&
printf '%s\n' '{"unattendedLimitMinutes": 60}' > /etc/claude-desktop-ssh/settings.json.new &&
chown root:root /etc/claude-desktop-ssh/settings.json.new &&
chmod 0644 /etc/claude-desktop-ssh/settings.json.new &&
mv -fT /etc/claude-desktop-ssh/settings.json.new /etc/claude-desktop-ssh/settings.json
```

Skip the commands and replace the entire folder when `/etc/claude-desktop-ssh` belongs to, or has been writable by, a different account. Any adapted version must retain `-T` and the `rm -f` line. The result is a root-owned `settings.json` holding the `unattendedLimitMinutes` key.